The Optimization Function Selection skill in Anthropic's bio-research plugin recommends an alignment conversation between a scientist and their PI (principal investigator) or committee, and offers four lines for it. The scientist opens with "I want to make sure we're aligned on how this should be evaluated", continues with "I see this as [framework], scoring [X] on [axis 1] and [Y] on [axis 2]", and asks "Do you agree, or do you see it differently?" The last line, "This matters because...", leads into an explanation of the downstream implications.